`~~source control` stands for a connected source control tool in the `/debug` skill of the Engineering plugin, part of Anthropic's knowledge-work-plugins repository. When that connection exists, the skill gives Claude two instructions: identify recent commits and PRs (pull requests) that touched the affected code paths, and check whether the issue correlates with a specific change.